**Why English reads 100% for every Claude model**

English appears as 100% for Claude Fable 5.2, Claude Opus 5.6, Claude Sonnet 5.6 and Claude Haiku 5.5 alike in Anthropic's multilingual results. That value is a baseline and not an accuracy figure: each language's result is stated as a percentage of that model's own English score. The results are zero-shot scores on a benchmark that carries the MMLU (Massive Multitask Language Understanding) test set into 42 languages, named Global-MMLU.